**I'm replaying saved OpenAI chat histories against Claude. What survives from the earlier assistant turns?**

Text and tool calls survive. For messages with the `assistant` role, Anthropic's OpenAI SDK compatibility layer for the Claude API fully supports `content` given as a string or as array parts of type `text`. It also fully supports both `tool_calls` and `function_call`.

Refusal and audio data in those turns is ignored. That covers content parts of type `refusal`, the message's `refusal` field and its `audio` field. If a saved assistant turn holds its information only in one of those places, that information has no effect on the replayed request.